The beta header for Linked billing on the Claude API has the value `user-profiles-billing-2026-10-01`. Linked billing is the beta feature through which a product's customers pay for Claude usage with their own Claude organization. The header has a narrow reach: it is needed only on requests that send `billing_policy`. A request without `billing_policy` does not have to include it.